CodeRabbit is a plugin listed in the Claude marketplace on claude.com. Its listing describes it as "AI-powered code review in Claude Code, powered by CodeRabbit." Once installed, the plugin brings CodeRabbit's review capability directly into Claude Code, where a developer can have code changes checked for bugs, security vulnerabilities, logic errors and edge cases. It depends on the CodeRabbit CLI (command-line interface), which has to be installed and authenticated first.